A small hotel's housekeeping schedule lives in an old program with menus, buttons and nothing else. No endpoint or integration hook exists, so every evening the night clerk retypes tomorrow's checkouts by hand. The developer hired to automate this has nothing to call from code.

Claude can use such a program the way the clerk does. The browser and computer toolsets in Anthropic's Python and TypeScript SDKs (both beta) are for building agents that work in a web browser or on a desktop, including in applications with no programmatic interface.

If the schedule is a web application, the browser use tool lets Claude navigate, read and interact with its pages. If it is installed software, the computer use tool gives Claude desktop screenshots along with the mouse and keyboard. Either way, the developer supplies the browser or desktop and a driver that operates it.